For a subtitle-polishing tool, a developer is writing a small check that tells contributors whether they have ever signed in to `ant`, the Claude Platform CLI, under the profile named `work`. She needs to know which files a sign-in leaves behind.

The CLI stores its credentials under `$ANTHROPIC_CONFIG_DIR`, which has an OS-specific default. Two files are involved, each named after the profile, the name under which a sign-in is stored:

- `credentials/<profile>.json` is written when you sign in.
- `configs/<profile>.json` is also created, on the first sign-in for that profile.

A contributor who runs this command for the first time therefore gets both `credentials/work.json` and `configs/work.json`:

```bash
ant auth login --profile work
```

A sign-in that names no profile uses the active profile, which is `default` until another is made active.